Yuki, a front-end developer, has built a small web app for her data team. She wants it to appear inside the company's DataHub interface, with its own entry in the side navigation, and she wants to try it on her laptop first.

An app of this kind is a Micro Frontend, or MFE. The DataHub Skills plugin in the Claude marketplace includes the `datahub-mfe-configure-app` skill, which configures a DataHub instance to load and display an MFE app. The skill is meant for cases where a user wants to register an MFE with DataHub, add an MFE to the nav sidebar, or set up MFE config for local development. Those cases match Yuki's list: registering the app with DataHub, giving it an entry in the side navigation, and setting up the config for the trial on her laptop.